Analytics and feedback features shrink when a Claude Enterprise organization adopts customer-managed encryption keys (CMEK). Skill and connector analytics leave out usage in chat, including chat in the unified Claude experience (chat and Cowork together). They hide custom connector names and replace custom skill and custom plugin names with a placeholder. This holds in the claude.ai analytics dashboard and in the Claude Enterprise Analytics API. Claude smart reports are off regardless of organization settings, and members can't rate responses with thumbs up or thumbs down.